**Keeping an `id` on stored Claude API messages after upgrading to TypeScript SDK v1**

An app that tags each message with an `id` may have declared this before v1 of `@anthropic-ai/sdk`:

```typescript
interface StoredMessage extends Anthropic.MessageParam {
  id: string;
}
```

On v1 (API version `2026-10-21`) the declaration is invalid, as is a class that implements the type, because the type is now a union of one type per role. If the stored messages all have one role, name that role's type, such as `UserMessageParam`. To cover every role, use an intersection:

```typescript
type StoredMessage = Anthropic.MessageParam & { id: string };
```